**Is the Patrick J. McGovern Foundation trying to automate grant officers out of a job with its Claude tool?**

No. Anthropic's customer case study says the Patrick J. McGovern Foundation (PJMF) centers its approach to AI on keeping humans in the loop, and that it develops AI tools to augment human expertise rather than replace it. Grant Guardian, the Claude-powered tool that PJMF built for financial due diligence (reviewing a nonprofit's finances before awarding a grant), follows that design. It helps grant makers identify areas that need further conversation or clarification, and it does not issue a yes-or-no decision. Nick Cain, the foundation's Vice President of Strategy & Innovation, said, "We do not position or expect the tool to be used as the deciding factor."